**Briefing: `/apollo:sequence-load` for outreach teams**

*What it is.* `sequence-load` is a skill in the partner-built Apollo plugin for Claude Code and Cowork, found in Anthropic's GitHub repository anthropics/knowledge-work-plugins. A single flow finds leads that fit given criteria, enriches them, creates deduplicated contacts and bulk-enrolls them in an Apollo.io outreach sequence.

*What you can target.* Five kinds of criteria are recognized, each tied to an Apollo search parameter:

- Job titles become `person_titles`.
- Seniority levels become `person_seniorities`.
- Industry keywords become `q_organization_keyword_tags`.
- Company size becomes `organization_num_employees_ranges`.
- Locations become `person_locations` or `organization_locations`.

*How enrollment is configured.* Contacts join the sequence through `mcp__claude_ai_Apollo_MCP__apollo_emailer_campaigns_add_contact_ids`, called with these values:

```
id: the sequence ID
emailer_campaign_id: same sequence ID
contact_ids: array of created contact IDs
send_email_from_email_account_id: the chosen email account ID
sequence_active_in_other_campaigns: false
```

The skill labels that last value the safe default.

*What can change afterward.* When a load finishes, the skill has Claude offer four follow-ups. The user can load another batch of leads, or review the sequence together with everyone enrolled in it. Specific contacts can be taken out with `mcp__claude_ai_Apollo_MCP__apollo_emailer_campaigns_remove_or_stop_contact_ids`. Pausing works by re-adding the contact, this time with `status: "paused"` and an `auto_unpause_at` date.